One subject recurs across nearly all of Anthropic's per-model prompting guides, with Claude Opus 5 the only guide whose topic list omits it. For Claude Sonnet 5 and Claude Opus 4.8 it is paired with thinking-depth calibration. Claude Haiku 5.5, Claude Fable 5 and Claude Fable 5.1 address it in terms of levels, while Claude Opus 5.5, Claude Sonnet 5.5 and Claude Fable 5.2 address its calibration. The guides for Claude Opus 5.6 and Claude Sonnet 5.6 list it with a single word: effort.